A tool for property managers sends scanned lease PDFs to Claude, and its request builder uses type annotations from the SDK's beta types. After the `anthropic` Python SDK is upgraded from 0.x to 1.x, the module fails at its import line, because the type for the PDF block is no longer there.

Version 1.x removed `anthropic.types.beta.BetaBase64PDFBlockParam`. The replacement is `anthropic.types.beta.BetaRequestDocumentBlockParam`, and the two types are identical. This is a pure rename, so the code that fills in the block keeps its logic.

```python
# Before (0.x)
from anthropic.types.beta import BetaBase64PDFBlockParam

# After (1.x)
from anthropic.types.beta import BetaRequestDocumentBlockParam
```

The developer changes the import and every other reference to the old name, including annotations on functions and variables. Running `pyright` or `mypy` with 1.x installed is a good cross-check for leftover references.